**"Model deprecations": lifecycle status across the Claude lineup**

"Model deprecations" is a Claude Platform documentation page that reports where each Claude model stands in its lifecycle. Its address is https://platform.claude.com/docs/en/about-claude/model-deprecations. Coverage extends to every Claude model, so restricted models appear alongside the rest. Claude Mythos 5.1 (`claude-mythos-5-1`) is one such model: it is available only to organizations verified through Anthropic's verification programs, and its status is Active (verification required). A team that uses several Claude models can read the lifecycle status of all of them on this single page.